# List Keys and Any-Value Keys Compared: Claude API Project Tags

The error codes for the Claude API's beta Project Tag Keys endpoints distinguish two kinds of tag key. A list key restricts projects to the values on its list, while an any-value key takes values that are not listed. Each kind fails in its own way, always with HTTP status 400.

| | List key | Any-value key |
|---|---|---|
| Accepted values | Active listed values, or the value the project already has | Any value except the archived values on its list |
| Rejected value | `tag_value_not_on_list` | `tag_value_archived` |

## Rejected values

A list key that reports `tag_value_not_on_list` needs the value added to its list first. If the value is archived, it must be made active again in claude.ai's settings. With `tag_value_archived`, the submitted value is one of the archived ones, only a project that already has it can keep it, and the remedy is to use another value.

## Limits

Two separate limits exist. `too_many_listed_tag_values` counts active values on a key's list, and once the maximum is reached, values have to be archived in claude.ai's settings first. `too_many_unlisted_tag_values` concerns an any-value key that has reached its limit of different values that are not on its list. The options there are to use a value the key has had before, to use another tag key, or to have an owner switch the key to a list in claude.ai's settings and add the value to that list.

## API access to values

For an any-value key, the API does not list values or add them, which is what `tag_key_not_list` reports. Switching the key to a list is something an owner can do in claude.ai's settings.